**Q: I assumed an MCP tool built from Anthropic's Python guide returns JSON unless told otherwise. Is that the default?**

No, the default is Markdown. The Python MCP Server Implementation Guide, a reference file of the mcp-builder skill in Anthropic's anthropics/skills repository, recommends supporting multiple output formats through a string enum. The tool's Pydantic input model exposes that enum as a `response_format` field, which falls back to `ResponseFormat.MARKDOWN`. A caller picks 'markdown' for human-readable output or 'json' for machine-readable output.

```python
from enum import Enum

class ResponseFormat(str, Enum):
    '''Output format for tool responses.'''
    MARKDOWN = "markdown"
    JSON = "json"

class UserSearchInput(BaseModel):
    query: str = Field(..., description="Search query")
    response_format: ResponseFormat = Field(
        default=ResponseFormat.MARKDOWN,
        description="Output format: 'markdown' for human-readable or 'json' for machine-readable"
    )
```